Priya is planning a family reunion with Claude's help and wants her two sisters to read the whole conversation. So far she has been pasting chunks of it into text messages, and she doesn't want a link that any stranger could open.

Claude's option to share a chat with specific people fits this need. Priya invites each sister by email address, and the chat stays private to the people she chose. Inviting by email is the default way to share a Claude chat, so she doesn't have to change anything first. Her sisters can then view a snapshot of the conversation, meaning the chat as it stood when she shared it.

If Priya later wanted anyone holding the link to view the chat, invited or not, she would use a public link for the shared chat instead.